**Decision guide: safe mode, restricted mode or script caps in Claude Code**

Three Claude Code environment variables sound like ways to rein in a session, but each is set differently and has its own exception.

| Goal | Variable | Flag | Exception |
|---|---|---|---|
| Troubleshoot a broken configuration | `CLAUDE_CODE_SAFE_MODE=1` | `--safe-mode` | Some managed configuration stays on |
| Start in restricted mode | `CLAUDE_CODE_RESTRICTED=1` | `--restricted` | Ignored in a settings file's `env` block |
| Limit how often a script runs per session | `CLAUDE_CODE_SCRIPT_CAPS` | | Misses runtime fan-out |

**Choose safe mode for diagnosis.** It starts Claude Code so that you can investigate a faulty configuration. If the launch uses `--bg`, pass `--safe-mode` and skip the variable.

**Choose the restricted variable when an export is handier than a flag.** It has the same effect as `--restricted` and requires v2.1.248 or later. Because a settings file cannot supply it, set it in the shell before launching `claude`.

**Choose script caps when a particular script should run only a few times.** The caps apply when `CLAUDE_CODE_SUBPROCESS_ENV_SCRUB` is set. The value is a JSON object: each key is a substring that Claude Code matches against the command text, and each value is an integer call limit.

```bash
export CLAUDE_CODE_SCRIPT_CAPS='{"deploy.sh": 2}'
```

This permits at most two calls to `deploy.sh` in the session. Since matching works on substrings, a shell-expansion trick such as `./scripts/deploy.sh $(evil)` counts against the cap like any other call. Fan-out at runtime through `xargs` or `find -exec` goes undetected, which makes the cap a defense-in-depth control: one layer among several.